**Saving tokens and time when running the RAG cookbook**

A developer who wants to limit token usage while working through the Claude Cookbook's July 2024 Retrieval Augmented Generation (RAG) guide can leave out the full end-to-end evaluation. Complete evaluation runs take a while and, on some usage tiers, can run into rate limits. As a measure of scale, 100 questions at around 6.3 seconds each added up to 10 minutes 31 seconds in the recorded run, which used Claude 3 Haiku for answers and Claude 3.5 Sonnet as judge. That timing is for the Level 3 pipeline, summary indexing plus re-ranking.